Reviewing agent transcripts, a data platform owner keeps seeing the same move. The agent announces that the question needs a join or a special date range, abandons the governed metrics and writes its own query.

Anthropic's warehouse skill skeleton, shown in its June 3, 2026 article "How Anthropic enables self-service data analytics with Claude," answers these excuses in advance. A block headed "Don't bail early" lists grounds on which Claude must not drop the semantic layer, the governed default path for data questions, for raw SQL:

```
> - "[custom date filtering / cohorts]" → [covered by time-dimension specs]
> - "[needs a join]" → [the metric layer already encapsulates its joins]
```

A placeholder marks 3–4 more pre-rebutted excuses that agents use to skip the semantic layer. The owner can build a similar list from his transcripts, pairing each excuse with its rebuttal.